**Four places where GPLv3 deals with the absence of warranty**

The GNU General Public License v3.0 (GPLv3), printed in full in the anthropics/skills repository's THIRD_PARTY_NOTICES.md, addresses warranty both in its terms and conditions and in the appendix that advises authors of new programs. The four passages differ in audience and purpose.

| Passage | Concerns | What it says |
|---|---|---|
| Section 15 | The user | To the extent applicable law permits, there is no warranty. Except when otherwise stated in writing, the program comes "as is", without express or implied warranty, including merchantability and fitness for a particular purpose. |
| Section 17 | Reviewing courts | If the warranty disclaimer (section 15) and liability limitation (section 16) cannot take local legal effect as written, courts shall apply the local law closest to an absolute waiver of all civil liability. |
| Appendix, file notices | The author | Placing notices at the start of each source file is safest, since it most effectively states the exclusion of warranty. |
| Appendix, startup notice | The author of a program with terminal interaction | On starting in an interactive mode, the program should print a short notice that it is free software and comes with "ABSOLUTELY NO WARRANTY". |

Section 15 also places the entire risk as to quality and performance on the user, along with the cost of necessary servicing, repair or correction. The fallback in section 17 does not apply when a warranty or assumption of liability accompanies a copy in return for a fee.

The appendix adds practical detail. Each file should hold at least the "copyright" line and a pointer to the full notice, and the author should supply electronic and paper mail contact information. The startup notice mentions hypothetical commands, 'show w' and 'show c', that display the appropriate parts of the license. Real commands might differ, and a GUI program would use an "about box".